Halfway through the checklist for a new claude-code-playground entry, an Anthropic staff member reaches an item he can only answer with "probably". The rest looks fine, and he is tempted to open the pull request and let a reviewer settle the doubt.

CONTRIBUTING.md rules that out. Staff adding an entry must work through every item in `_template/PREFLIGHT.md`, the checklist that forms the second of the four steps for a new entry, with none skipped. The instruction continues: "If any item is not a clear yes, stop and ask before opening a pull request." An answer of "probably" falls short of a clear yes, so the order for him is fixed. He stops, asks about the uncertain item, and holds the pull request back until he has done so.